**Design note: where the report builder for our Claude eval comes from**

*Context.* Our eval was built with `/claude-api build-eval`. Its artifacts are in `.claude/hillclimb/<flow>/`, transcripts are in `traces/` under that directory, and our runner and inputs stay where the codebase already had a place for them. The results page, `report.html`, is generated by a builder script that is run with `node` and given the artifact directory as its argument. We need to choose how teammates get that script.

*Option A: rely on the skill.* `build-report-lite.mjs` is distributed with the claude-api skill, and our repo doesn't contain it by default. A teammate first runs any `/claude-api` command, which extracts the guides together with `shared/evals/report/build-report-lite.mjs`, and then points the builder at `.claude/hillclimb/<flow>/`. Nothing extra is committed, but each person needs the skill.

*Option B: copy the lite builder.* Placing `shared/evals/report/build-report-lite.mjs` inside the committed eval directory makes the eval fully self-contained. The cost is one dependency-free file of 15 KB.

*Option C: copy the full viewer.* This means `build-report.mjs` together with `lib/`, roughly 1 MB. It has a precondition that the other two options lack: those files aren't always on disk, and they can be committed only when they are actually there.

*Decision.* Option B. We want the report reproducible from a checkout alone, and 15 KB is a small addition. Option C stays open if someone has the full viewer on disk and we want it enough to carry about 1 MB.